Kenji asked Claude to run a slow dependency install and expected it to be killed after two minutes. Instead, Claude moved on while the install kept going.

This is auto-backgrounding in Claude Code. When a foreground command hits its timeout, Claude Code can shift it to the background rather than ending it. The result says so:

```
Command did not complete within its 120s timeout and was moved to the background
```

The seconds match whichever timeout applied, and the task ID and the path of the file receiving the output follow. If Kenji prefers a hard stop, he can turn the behavior off:

```bash
export CLAUDE_CODE_DISABLE_BACKGROUND_TASKS=1
```

Running in bare mode has the same effect. In either case, a command that reaches its timeout stops.